Halfway through a test in his macOS virtual machine, a hobbyist sees the agent start working in the wrong app. He wants to stop it and give a correction without losing the session, and later to leave cleanly.

The agent in the computer-use-best-practices quickstart, part of Anthropic's claude-quickstarts repository, runs as an interactive session. It repeats a cycle of streaming the model's response, running the requested tool and printing usage, until the model stops calling tools. At that point a prompt appears for a follow-up message:

```
you >
```

He does not have to wait for it. Pressing Ctrl-C at any time interrupts the current turn and drops straight to the same `you >` prompt, where he can type the correction as his next message. When he is finished, entering an empty line at the prompt exits.